Someone at a stand-up asks the developer of a screenwriting-feedback tool on the Claude API a quick question: has Anthropic kept any of the tool's messages longer than usual? He wants a single command that answers it.

With Access Transparency enabled, each such preservation is written as a `cmek_preserve` activity on the Compliance API Activity Feed. A GET request filtered by `activity_types[]` lists them:

```bash
curl --fail-with-body -sS -G \
  "https://api.anthropic.com/v1/compliance/activities" \
  --data-urlencode "activity_types[]=cmek_preserve" \
  --data-urlencode "limit=50" \
  -H "x-api-key: $ANTHROPIC_COMPLIANCE_ACCESS_KEY" \
  -H "anthropic-version: 2026-10-21"
```

The pattern matches the one for `anthropic_access` events, which record human views; only the filter value changes. The Compliance API must be turned on for the feed to be readable. Events can take up to 2 business days to arrive, so a very recent preservation might not be listed yet.